An engineering lead at a subtitling company finds that her services call Claude through the Messages API on four different models. She wants to write one shared to-do list for moving all of them to `claude-opus-5-6`.

A single list won't fit, because the migration steps for Claude Opus 5.6 depend on where the code starts. The checklist covers ten starting models: Claude Opus 5.5, 5, 4.8, 4.7, 4.6, 4.5, and 4.1, plus Claude Sonnet 5.6, 5.5, and 5. Some items are universal, such as updating the model ID. Others are narrow: removing prefilled assistant turns is listed only for Claude Opus 4.5 and 4.1.

She should keep one shared list for the universal items and one short list per starting model. These steps are for Messages API code; Claude Managed Agents has its own steps for moving an agent to a new model.